Customers of a flat-pack furniture maker upload exploded assembly drawings and ask which replacement fastener they need. The app passes each drawing to Claude Sonnet 5.5 as one image, and tiny part callouts are sometimes misread, so a staff member has been cutting drawings into pieces by hand before upload.

That manual step can become a tool. For technical drawings and dense charts, give Claude Sonnet 5.5 a way to crop the image, zoom into it, or run code on it. The model reads such inputs markedly more accurately when it has these tools. A working definition to start from is the crop tool recipe at https://platform.claude.com/cookbook/multimodal-crop-tool.

One condition applies to this app. On technical drawings the tools help only when effort, the setting for how much the model thinks, is `high` or above, so the developer should check that level as well.